Lars runs a furniture workshop outside the United States and subscribes to Claude Max. His payment card is registered at one address, while the business operates from another, and he wants his Claude account billed to the business location. Before writing to anyone, he wants to know what paperwork to gather.

Claude Max sets the billing address to match the payment method automatically, so a different address has to be requested from Anthropic's Support team, with documentation that verifies the primary business location. For non-US customers, that document is a VAT registration certificate, and it must match the location being requested. Lars should check that his certificate matches the workshop location, then contact Support with it.

After verification, his billing address won't automatically update when he changes payment methods.